Not attested (`not_attested`) is the claude.ai Security posture result for a manual control that has no attestation in effect. A manual control, such as `oauth_conditional_access`, depends on a person's recorded statement because Anthropic cannot read the setting. An automatic control, such as `sso_enabled`, does not fall to this result when its attestation ends. Its result returns to following the automatic check of the current value against the recommended value.